Salesforce in Claude, the beta plugin that brings Salesforce data and workflows into Claude, acts through each user's own Salesforce account. Claude signs in as that user and sees only what the user's existing Salesforce permissions already allow. Writes have an additional check: by default, Claude asks the user to approve each proposed change before it is written to Salesforce.